**Q: Does `/claude-api latency-optimize` just hand me a timing report, like a profiler would, and leave the experiments to me?**

Measurement is only half of what it does. The command, which comes from the Claude API skill and runs in Claude Code, has two jobs:

- **Measuring.** It finds where your application spends time waiting for the Claude API.
- **Testing changes.** It tries out changes intended to shorten that wait without lowering the quality of the output.

Timing matters when you reach for it. Anthropic recommends first engineering a prompt that works well with no model or prompt constraints, and trying latency reduction afterward, because optimizing prematurely might keep you from discovering what top performance looks like.